**People call prompt caching a free win on the Claude API, yet my before/after run shows a higher cost. Is the advice outdated?**

Check first whether you measured a cold cache. Cache writes are billed at 1.25x, and when writes dominate a test, caching reads as a regression even though it lowers cost without lowering output quality.

A valid reading needs a warm cache, meaning one that earlier requests have already filled. Send the sample requests sequentially, one after another, and count cost from the second request onward. Leave the first request out of the comparison, because it is the one that finds the cache empty. Make the keep-or-revert decision on those warm numbers.